**Sharing what a review helper has learned with the whole team**

Priya leads a four-person backend team. Her code review helper in Claude Code has picked up the team's preferences over several weeks, but those notes exist only on her laptop, and she keeps pasting them into chat for her colleagues.

Her helper is a Claude Code subagent, a specialized assistant defined in a markdown file, and its `memory` frontmatter field gives it a directory that survives across conversations. The recommended default scope is `project`, because it makes the subagent's knowledge shareable via version control.

```yaml
---
name: code-reviewer
description: Reviews code for quality and best practices
memory: project
---
```

With this scope the notes live in `.claude/agent-memory/<name-of-agent>/`, which Priya can commit. The field has no effect if auto memory is turned off through the `autoMemoryEnabled` setting or `CLAUDE_CODE_DISABLE_AUTO_MEMORY`.